Not every successful response on a Claude message thread (beta, header `message-threads-2026-08-12`) can be continued. A thread stays with a single model, so the Messages API does not save a turn that a server-side fallback model produced in place of the requested one. Your application receives the reply and should keep it in its own copy of the conversation, because the server has none. To detect the case without waiting for a 404 on the next request, check `usage.iterations` for a `fallback_message` entry.